Which of our automation accounts hold the admin position across the whole organization? Carlos, IT lead at a regional travel agency, gets this question from his director and would like to answer it from Terraform.

The Anthropic Terraform provider, in public beta, has a data source called `anthropic_service_accounts`. Every entry in its `items` list includes `organization_role`, a read-only String that holds the service account's org-level role. The available values are "admin" and "developer".

With only two values to consider, Carlos can filter on one of them and print each matching account's `name`, the slug identifier that an admin chose:

```hcl
data "anthropic_service_accounts" "all" {}

output "admin_accounts" {
  value = [for sa in data.anthropic_service_accounts.all.items : sa.name if sa.organization_role == "admin"]
}
```

Swapping "admin" for "developer" lists the other group. The data source reports the role and does not change it.